**Design review: a newly acquired subsidiary and the nightly Claude cost job**

*Context.* A Go service reads the Claude cost endpoint (beta header `analytics-usage-cost-2026-08-24`) every night with a parent organization's key, which reports across child organizations. A new child organization joins next week without access to project tags.

*Risk.* Project grouping (`claude_project_id`) and project filtering (`ClaudeProjectIDs` in Go) succeed with a parent key only if all the organizations being read have access to project tags. A request that reads the newcomer would return a `400` error.

*Decision 1.* The job fills `OrganizationIDs` with the children that have access. Listing the others is how an organization gets left out.

*Decision 2.* A proposal to add `model` and hourly buckets is rejected for this job. A parent key that groups by `claude_project_id` is held to `1d` buckets or an unset width, a range of up to 31 days, and no other dimension such as `model`.

*Decision 3.* Name lookups become a per-child task. Get Chat Project Usage and Get Project Usage aren't callable with the parent key, so each child's Analytics API key supplies project names.

*Decision 4.* The planned tag report joins that per-child task. Every organization keeps its own tags, and a parent key receives a `400` when it groups or filters by project tags or by chat and session tags. For chat and session tags, the Go filter goes in `Tags`, nested under `ClaudeApps`. Its JSON shape is:

```json
{"claude_apps": {"cost_code": ["CC-4410"]}}
```

The SDK still places that key and value in the URL, where request logs can capture them. The rules for project tag keys and values apply here too, and the SDK handles URL encoding.